**When exactly does Claude Managed Agents check that my inference geography pins match? I assumed a mismatch would only show up once a subagent actually ran.**

It is caught earlier than that, as a 400 validation error. In multiagent sessions on Claude Managed Agents (beta), the `model.inference_geo` pin of the coordinator and of each agent on its roster must all hold one value or all be unset. The API validates this at two points:

1. When the coordinator agent is saved.
2. When a session is created with a `model` override that changes any of the pins.

Because of the second check, an agent that saved cleanly can still be refused at `sessions.create()` if the override leaves the pins out of line. Keep the override's pin consistent with the rest of the roster.